The Gemini MCP plugin for Claude lists 19 tools in its claude.com marketplace entry, and every tool name starts with the prefix `gemini_`. They cover authentication status (`gemini_auth_status`), market data (for example `gemini_list_prices`), prediction markets (such as `gemini_list_prediction_events`), networks and assets (such as `gemini_get_network`) and account data (for example `gemini_list_balances`) on the Gemini digital-asset exchange.